**Q: I look after our Claude Code hooks, and one that calls an MCP server seems to have fired twice when the server restarted. Is that expected, and did anything else about hooks change with it?**

It is expected from Claude Code 2.1.354 on. That release changed `mcp_tool` hooks to retry when their server restarts or its connection keeps dropping, where they used to block. Because of the retry, a hook may run twice. To block if the retry fails, set:

```json
"onFailure": "block"
```

Version 2.1.354 also changed managed `PostToolUse` hooks. When such a hook rewrites the output of a failed tool call, the call now stays an error, so the hook can't turn the failure into a success.